An infrastructure contractor, Oleg, keeps notes, sample configuration files and small check scripts for Docker, Kubernetes and Terraform. He wants to bring them into a Claude Code plugin while keeping each product's material together.

The component-patterns reference, part of the plugin-structure skill in Anthropic's plugin-dev plugin, describes tool-based skill organization for this purpose. There is one skill per tool or technology, and in the example each has a `SKILL.md` plus a `references/`, `examples/` or `scripts/` folder:

```
skills/
├── docker/
│   ├── SKILL.md
│   └── references/
│       └── dockerfile-best-practices.md
├── kubernetes/
│   ├── SKILL.md
│   └── examples/
│       └── deployment.yaml
└── terraform/
    ├── SKILL.md
    └── scripts/
        └── validate-config.sh
```

The pattern is suggested for tool-specific expertise, complex tool configurations and tool best practices. Oleg's notes can go in `references/`, his sample files in `examples/`, and his check scripts in `scripts/`, each under the skill for its tool.